After hours of waiting, a quantitative researcher at a small fund has one fear about his probability problem: that the step meant to write up the argument ends without producing any file.

The draft step of the proof tail in `/math-proof:siege` (math-proof plugin) handles that. Once the rounds end, the skill launches one `math-proof-judge` sub-agent with the DRAFT BRIEF to write `DIR/proof.md`, where DIR is the run directory. If the file does not exist when the step is over, the draft judge is launched one more time with this first paragraph added: "DIR/proof.md was not written; write it now from the material named below." If it still does not exist, the run stops and reports. When no wave of worker queries ever ran (R = 0 in state.md), the brief instead says "(no wave completed before the rounds ended — work from the summary and ledger)".